**`agent_address`, `jwt_svids` and `daemon_mode`**

`agent_address` and `jwt_svids` in spiffe-helper's `helper.conf` say where tokens come from and which ones to request. The first names the SPIRE Agent socket. The second lists JWT-SVIDs (signed JWT workload identities), each with an audience and a file name; for the Claude API the audience is always `https://api.anthropic.com`.

```text
agent_address = "/run/spire/sockets/agent.sock"
cert_dir      = "/var/run/secrets/anthropic.com"
daemon_mode   = true

jwt_svids = [{
    jwt_audience       = "https://api.anthropic.com"
    jwt_svid_file_name = "token"
}]
```

`daemon_mode = true` restates the helper's default.